# Protocol era in the MCP Inspector

The Model Context Protocol (MCP) changed substantially in its 2026-07-28 revision. The MCP Inspector, a debugging tool for MCP servers, handles the divide with a concept called **protocol era**. A *legacy* connection follows the protocol as it stood before that revision, and a *modern* connection follows it as of that revision.

Era is chosen per server and is independent of the transport. One HTTP URL can be inspected as a legacy server or as a modern one, and several Inspector tabs present different controls and different traffic according to the era in effect.

## Where the setting lives

Every server in the Inspector carries a `protocolEra` whose value is `legacy`, `auto` or `modern`. Web client users find it under **Server Settings**. In a catalog or config file it is a field on the server:

```json
"protocolEra": "modern"
```

A server starts out as `legacy`, the default. In that mode the Inspector connects with a plain `initialize` request and sends no probe of any kind.

## What a connection reveals

After connecting, the Inspector displays the era that was actually negotiated in two places: as a badge on the Messages header of the **Protocol** tab, and in **Connection Info**.

A modern connection also draws information from the `server/discover` request:

- `capabilities`, which include `extensions`
- `instructions`
- `supportedVersions`, the list of versions that the server supports

The server's name and version are delivered in the result's `_meta`, under the key `io.modelcontextprotocol/serverInfo`.